**What a Skill Is, According to the skill-creator Guide**

Anthropic's GitHub repository anthropics/financial-services contains, inside its financial-analysis vertical plugin, a skill named skill-creator. It is a guide to building effective skills, intended for users who want to create a new skill, or update one they already have, that extends Claude's capabilities with specialized knowledge, workflows or tool integrations.

The guide defines a skill as a modular, self-contained package that gives Claude specialized knowledge, workflows and tools. It compares skills to "onboarding guides" for particular domains or tasks. In its account, a skill changes Claude from a general-purpose agent into a specialized one that carries procedural knowledge no model can fully possess.

Four kinds of contribution are listed:

1. **Specialized workflows**, which are multi-step procedures for specific domains.
2. **Tool integrations**, which are instructions for working with specific file formats or APIs.
3. **Domain expertise**, which covers company-specific knowledge, schemas and business logic.
4. **Bundled resources**, which are scripts, references and assets for complex and repetitive tasks.

On disk, the guide says, every skill is a folder. One file is mandatory: SKILL.md. The bundled resources are optional and fall into three subfolders. Executable code in Python, Bash or similar languages goes in `scripts/`. Documentation meant to be loaded into context as needed goes in `references/`. Files that are used in the output, such as templates, icons and fonts, go in `assets/`. A skill that needs none of these resources can consist of SKILL.md alone.